The demand picture in the `supplier-quote-request` skill of Anthropic's Claude for Manufacturing plugin is the volume information included in a supplier quote request. It consists of three labelled figures: historical usage, open demand, and forecast volume clearly labelled as a forecast. Each carries its window and as-of date, or is replaced by an explicit statement of absence such as "no forecast supplied." The skill reasons that suppliers price 100 a year very differently from 10,000 a year. It also holds that a package stating only the absence of usage has no demand picture.